**The server's database is optional and absent by default**

The database of a self-hosted Claude Managed Agents server stores data such as agents, sessions, and session history. You have to set it up, because the default configuration has none. Until a database exists, the server holds the same data in memory, and any restart erases it. The log, traces, and metrics are handled separately: the server keeps no log files and stores no traces or metrics.